The W3C trace context propagator is what to register with OpenTelemetry when requests from the Anthropic SDK have no `traceparent` header. On every request, the SDK writes headers such as `traceparent` with your application's propagator, and this is how the trace context reaches the Claude API. A propagator that also writes baggage (key-value pairs in the `baggage` header) causes the SDK to send your baggage to the API as well. Registering the trace context propagator alone sends trace context with no baggage.